An integration that needs a different tool set partway through a Messages API session can hit preserved thinking, the check that encrypted thinking blocks return with their original tools, messages, and system prompt. It affects any account on Claude Mythos 5.2 or Claude Fable 5.2, and accounts from August 31, 2026 (00:00 UTC) onward on Claude Haiku 5.5, Claude Sonnet 5.5, Claude Opus 5.5, or Claude Fable 5.1. To add or drop tools while leaving earlier turns untouched, use mid-conversation tool changes, a beta feature. Confirm that it is available if you use Amazon Bedrock, Google Cloud Vertex AI, or Microsoft Foundry.